**Picking tool B or tool C from tool A's result, without a model turn in between**

*I assumed that deciding which tool comes next always takes another trip through the model. Is that so on the Claude API?*

No. Programmatic tool calling lets Claude put the decision in the code it runs in the code execution container. The feature needs the code execution tool at version `code_execution_20260120` or later. In this Python example, Claude's code branches on file size:

```python
path = "/tmp/example.txt"
file_info = json.loads(await get_file_info({"path": path}))
if file_info["size"] < 10000:
    content = await read_full_file({"path": path})
else:
    content = await read_file_summary({"path": path})
print(content)
```

The result of `get_file_info` is parsed with `json.loads`. A size under 10000 leads to `read_full_file`, and any other size leads to `read_file_summary`.